**If I set a color with `/color` and then send the session to the background, does the color get lost?**

No, it carries over. Claude Code's agent view, the research-preview screen you open with `claude agents`, tints each session's name with whatever color `/color` set inside that session. This holds when you move an open session to the background by pressing `←` on an empty prompt, and also when you do it with `/background`.

Keep the name's tint separate from the icon at the start of the row. The icon's color reports the session's state, such as yellow for Needs input or green for Completed, while the name's color is the one you picked.